`latency-optimize` is a subcommand of `/claude-api`, the command of the Claude API skill, and it runs in Claude Code. It helps a developer whose application feels sluggish during calls to the Claude API, because it measures where that application is waiting for the API. The full invocation puts the subcommand after the skill's command:

```
/claude-api latency-optimize
```